# Runbook: adaptive thinking rollout for Go, C#, Java and PHP clients

Use this runbook when a service built on one of Anthropic's Go, C#, Java or PHP SDKs moves from extended thinking (a fixed thinking budget chosen by the developer) to adaptive thinking (Claude chooses how much to reason). It applies to models that support adaptive thinking: Claude 4.6 and later, and Claude Mythos Preview.

**Step 1. Switch the mode.** Set the thinking field to type `adaptive` and remove the budget. In Go and C#, search for `Thinking` and `BudgetTokens`. In Java and PHP, the budget is spelled `budgetTokens`. If the target model has thinking always on or on by default, omitting the thinking field is also valid.

**Step 2. Choose an effort level.** Effort controls thinking depth. The API field `output_config.effort` appears as `OutputConfig.Effort` in Go and C#, and as `outputConfig.effort` in Java and PHP. Reject any patch that maps the old budget figure onto a level. Begin at Anthropic's recommended effort level for the model, then run your own evaluations at several levels and compare.

**Step 3. Size the output limit.** The API's `max_tokens` is `MaxTokens` in Go and C#, and `maxTokens` in Java and PHP. It has to cover thinking as well as the reply.

**After deployment.** Watch for responses that end with `stop_reason: "max_tokens"`. Each one hit the limit. The on-call engineer has two remedies: give the request a higher limit, or drop it to a lower effort level.